**I edited a file in the Claude Desktop Code tab and can't find a Save button anywhere. Did I lose my changes?**

No. The file pane saves your edits automatically by default, which is why it displays no **Save** button. If you'd rather control saving, open the pane's **⋯** menu and uncheck **Auto save**. From then on, after changing a file you click **Save** to write the edits or **Cancel** to revert them. One more thing to watch for is a warning in the pane that the file changed on disk. When that appears, you decide in the warning itself whether to save your edits over the version on disk or to discard your edits.